**What should I think about when a Claude Code plugin gets large?**

The advanced `enterprise-devops` example in the plugin-structure skill of Anthropic's plugin-dev plugin offers five scaling considerations, each pairing a goal with a design choice. For performance, it uses separate MCP servers for parallel operations. For organization, it relies on multi-level directories for scalability. Maintainability comes from shared libraries, which reduce duplication. Flexibility comes from environment configs, which enable customization. Security is handled through layered security hooks and validation. In the example plugin these choices correspond to its three servers under `servers/`, nested folders such as `commands/ci/`, the `lib/` directory, `config/environments/` and the hooks in `hooks/hooks.json`.